An eval for a Claude-powered app may have been built without cost or latency selected for display. Once a hillclimb sets out to reduce one of them, that earlier choice no longer decides the matter: the goal forces the column to exist. A cost goal requires `cost_usd` and a latency goal requires `latency_s`, and the place to list the field is `perf_fields` in the loop's state file, `_state.json`.